Sharing a Claude chat that drew on work or school Microsoft 365 data exposes Claude's written response, including whatever data it incorporated, but not the raw tool call results, which stay visible only to the person who requested the chat. Files are a separate matter: other members of the organization may be able to open Microsoft 365 files that Claude handed over during the conversation. These visibility rules belong to Claude's Microsoft 365 connector.